**The request names a spreadsheet package but leaves out one line**

Jun, a student building a budgeting app, asks Claude for an Excel file through the API. He trimmed the `tools` list from his request because he assumed the prebuilt spreadsheet package was enough.

That package is a Claude Skill, and Skills require the code execution tool to be enabled, since Claude uses code execution to create the file. The October 14, 2025 Claude Cookbook shows the complete beta request in the anthropic Python SDK:

```python
response = client.beta.messages.create(
    model="claude-sonnet-4-6",
    max_tokens=4096,
    container={"skills": [
        {"type": "anthropic", "skill_id": "xlsx", "version": "latest"}
    ]},
    tools=[{"type": "code_execution_20250825", "name": "code_execution"}],
    messages=[{"role": "user", "content": "Create an Excel budget file."}],
    betas=["code-execution-2025-08-25", "files-api-2025-04-14", "skills-2025-10-02"],
)
```

The response includes a `file_id` for the created file, which Jun downloads with the Files API.